**The memory store option isn't in the Claude Console form when I schedule an agent on my self-hosted environment. So self-hosted just doesn't support memory stores?**

It does support them; the gap is in the form. In Claude Managed Agents, a scheduled deployment (beta) starts agent sessions on a cron schedule, and one that targets a self-hosted environment is allowed to attach memory stores. The Claude Console deployment form does not currently offer that option for self-hosted environments. Attach the memory store through the API or the SDK instead. The resources that a self-hosted deployment can't use are `file` and `github_repository`, which both need a cloud environment.